**Something went wrong mid-session, and the stream should stay open**

Halfway through a code review run on Claude Managed Agents (beta), a failure notice appears on the event stream. Leaving the loop at that point could mean missing later events, since work may remain open in the session. A Ruby client prints whatever message is available, guarding against nil, then moves to the next event. The notice in question has the type `:"session.error"`.

```ruby
stream.each do |event|
  if event.type == :"session.error"
    warn(event.error&.message || "unknown")
    next
  end
  # handle the remaining event types here
end
```